A developer making an outdoor events app has tool definitions scattered across several files and wants one consistent place from which Claude's tools can be searched.

The Claude Cookbook recipe "Tool search with embeddings" keeps its searchable tools in a Python list named `TOOL_LIBRARY`. Each entry is a dictionary with `name`, `description` and an `input_schema` of `"type": "object"` that has `properties` and a `required` list. Its weather tools are `get_weather`, `get_forecast`, `get_timezone` and `get_air_quality`. Here is the list with one of them:

```python
TOOL_LIBRARY = [
    {
        "name": "get_timezone",
        "description": "Get the current timezone and time for a location",
        "input_schema": {
            "type": "object",
            "properties": {
                "location": {
                    "type": "string",
                    "description": "City name or timezone identifier",
                }
            },
            "required": ["location"],
        },
    },
]
```

He can gather his own definitions into the same shape, since semantic search needs a library of tools to search through.